Rivet, also called the Zoom Rivet SDK, is a server-side framework for Zoom integrations written in JavaScript or TypeScript. That description comes from the `rivet-sdk` skill of the Zoom plugin, a partner-built Claude plugin for planning, building and debugging Zoom integrations. The plugin lives under `partner-built/zoom-plugin` in Anthropic's `anthropics/knowledge-work-plugins` GitHub repository. The skill's overview file, `rivet-sdk.md`, directs readers to `SKILL.md` for full documentation and navigation on Rivet.